**Q: Do we need a maintenance window or a state export to upgrade our Claude apps gateway? I assumed each replica keeps its own data and that a rollback would choke on the newer schema.**

Replicas of the Claude apps gateway are stateless, and the gateway keeps its state in PostgreSQL. A rolling restart therefore loses no gateway state. When you upgrade, the new gateway binary migrates the database schema at boot, so there is no separate migration step to run, although the database role needs rights to create and alter tables. Rolling back is also safe for the schema, because a prior binary ignores migrations it doesn't know. Configuration is the part to check before a rollback: a config key that a later release added can stop the prior binary from booting.